A small radio station runs a nightly job on an old server in the back office. The job should pull Claude spending figures into the budget sheet. The server has no identity provider to vouch for the job, and the volunteer who wrote it doesn't want it to act as any one person.

For the station's Claude Console organization, a Console Admin API key fits. It is a stored secret that belongs to the organization, not to a person. It suits two cases: an automated job with no identity provider, and a tool that takes only a key.

An admin creates the key at `platform.claude.com/keys/admin-keys`, selects an expiration, and saves the `sk-ant-admin01-` secret in a secrets manager. The job then uses the key to call the Usage and Cost Analytics API, which reports token usage and cost.